A developer who runs `/plugin marketplace add https://example.com/other-marketplace.git` in Claude Code and sees an error containing `is blocked by enterprise policy` has tried to add a marketplace that the organization's policy doesn't permit. After that phrase, the message lists the allowed sources. This is the result on a machine where the administrator has set an allowlist of marketplace sources in managed settings and the requested source falls outside it. The key that holds that allowlist is `strictKnownMarketplaces`.